A data analyst named Tomás has the address of his team's reporting server pasted in a note. He wants that server attached to his claude.ai account, and he needs to know what to type.

Since Dec 3, 2026, Claude Code has offered a command for this on paid plans, in eligible setups:

```
claude mcp add --web
```

Tomás supplies two things with it: a name and the server's https:// address. The command is for remote MCP servers, and with the `--web` option the server is added to his claude.ai account as a connector, which is the form a remote MCP server takes on the account. His Claude Code configuration is left as it was. To finish, Tomás continues on claude.ai, which Claude Code usually opens in the browser; otherwise Claude Code prints a link.